Zero data retention (ZDR) for end customers is an arrangement in which some companies that build on Claude offer ZDR to their own customers, called end customers. It is available on certain models only. For promptable offerings, where the product's users can direct or prompt the model, the company has two obligations: it must accept Anthropic's terms, and it must check which of its end customers are eligible. When the people using the product have no way to direct or prompt the model, the company should begin by checking whether it needs the terms.